A therapist can monetize therapeutic AI agents, a fitness trainer can build personalized workout applications, and a financial analyst can create DeFi strategy agents. Christel Buchanan offered these cases to show that domain expertise is enough to become an entrepreneur on her no-code platform. In Anthropic's case study she credited Claude with turning that platform, ChatAndBuild, into an "entrepreneurship enablement engine" after it had been a development platform.